**I'm new to Claude Platform on AWS and want to count tokens from the command line. What credentials and headers does the curl request need?**

You sign the request with AWS SigV4 (AWS request signing) and identify your workspace in a header. A call to the beta count_tokens endpoint looks like this:

```bash
curl https://aws-external-anthropic.$AWS_REGION.api.aws/v1/messages/count_tokens \
    -H 'Content-Type: application/json' \
    -H 'anthropic-version: 2026-10-21' \
    --aws-sigv4 "aws:amz:$AWS_REGION:aws-external-anthropic" \
    --user "$AWS_ACCESS_KEY_ID:$AWS_SECRET_ACCESS_KEY" \
    -H "x-amz-security-token: $AWS_SESSION_TOKEN" \
    -H "anthropic-workspace-id: $ANTHROPIC_AWS_WORKSPACE_ID" \
    -d '{"messages": [{"content": "Hello, world", "role": "user"}], "model": "claude-opus-5-5"}'
```

Signing uses the service name `aws-external-anthropic` plus the access key ID and secret passed to `--user`. Two headers finish the setup: `x-amz-security-token` carries the AWS session token, and `anthropic-workspace-id` carries your workspace ID.